**Q: We just closed the month and our trade clearing account in TRES still has a leftover balance from swaps. Is there a skill for that, and what else is it meant to handle?**

That is a main case for the tres-asc845-swap-reprice-skill in the TRES Finance plugin for Claude Code: a swaps or trade clearing account with a non-zero residual after month-end. It is also intended for users who want to apply ASC 845 (Nonmonetary Transactions) to a population of swap transactions. The skill is written to trigger as well when a user mentions "setBatchUseCounterpartyFiatValue", "counterparty fiat value", "swap repricing", "clearing account net to zero" or "equal value exchange". In each case it reprices the inflow legs of swaps to match the outflow legs.